**Q: So my Claude Code mod adds a `/tally` command, and when I run it I just get "first-mod registered /tally but no answer came back". It's clearly registered, so why no output?**

Registering a command isn't enough; a `command.run` hook has to answer it. That reply, like `no command.run hook answered it`, has two possible causes.

First, no hook answered. Your module may have no `command.run` hook, the hook's filter may name a different command, or the hook may have returned `next(e)`.

Second, Claude Code skipped the hook, which happens when it throws, exceeds its time limit, or returns a result of the wrong shape. Passing `focus: false` to `$.ui.open` is one way to end up with a skipped hook, so check for that as well.